Two checks decide whether a request with no up-front thinking goes through on Claude Haiku 5.5, Claude Opus 5 or Claude Sonnet 5.5. First, effort can't be above `high` on any of them. Second, the thinking type has to match the model. A router that sends traffic to all three on Claude Platform therefore needs a branch: Haiku 5.5 and Opus 5 requests carry `"thinking": {"type": "disabled"}`, and Sonnet 5.5 requests carry `"thinking": {"type": "between_tools"}`.